**Is there a name for making Claude write out what it intends to do, checking that with code, and only then letting it act? I'm authoring Agent Skills.**

That's the "plan-validate-execute" pattern. Claude first produces a plan in a structured format. A script then validates the plan, and execution comes only after that check. The reason for the extra step is that Claude can make mistakes on complex, open-ended tasks, and a scripted check on the plan catches them early.

Four kinds of work call for it: batch operations, destructive changes, tasks with complex validation rules, and high-stakes operations. A Skill that updates dozens of PDF form fields from a spreadsheet is a typical batch case.